**Claude Opus 5.6 and background compaction by platform**

Claude Opus 5.6 (`claude-opus-5-6`) can be used with background compaction, the Messages API beta (`compact-2026-09-04`) that summarizes while a conversation continues, on five platform entries.

- **Listed:** Claude API; Amazon Bedrock (bedrock-runtime), through InvokeModel with the beta in the request body; Claude Platform on AWS; Claude Models on Google Cloud (Google managed); Microsoft Foundry (hosted on Anthropic)
- **Not listed:** Amazon Bedrock; Microsoft Foundry (hosted on Azure)